The sign-in code for Sign in with Claude (beta) sends users to Claude and signs them in, using the OAuth app that you created in the Claude Console. You can add it from two starting points: your app or website, or your connector. These aren't unrelated implementations. The procedure for letting people sign up from a connector builds on the steps for signing users in from an app or website. Writing this code comes after creating the OAuth app and before testing and publishing it.